**Which block failed, and what does the API suggest doing about it?**

A developer whose Claude Mythos 5.2 request was rejected after a history edit can answer both questions from the error text. Its opening path, in the form `messages.N.content.M`, points to the rejected thinking block. The text then proposes removing that block or setting `thinking.block_binding.prefix_mismatch_behavior` to `"drop_block"`. Requests sent without the beta header for that field get an added sentence naming it. A pointer to the first changed message is optional and may be absent. This is the Claude API's "bound to a different conversation" 400.